**Our MCP server returns ticket links, the domain is allowlisted, yet fetching them fails. Why?**

An MCP tool result is not an accepted source of URLs for `web_fetch` in Claude Managed Agents (beta). The tool opens only URLs that have already appeared in the session through certain sources, and these do not count:

- an MCP tool result
- the agent's configuration, including `allowed_domains` entries
- the system prompt
- Claude's own output
- output of `bash` and the other sandbox tools
- a file attached to a user message

Allowlisting a domain therefore limits where `web_fetch` may go without making any particular URL openable. When the agent must fetch a URL that has not appeared in the session, send it in the text of a user message.